**Q: We already call Claude on Amazon Bedrock with SigV4. Moving to Claude Platform on AWS is just a URL swap, right?**

It's more than that. SigV4, the AWS request signing method, remains supported, but Claude Platform on AWS is a separate Anthropic-operated service. These parts of your integration are in scope, depending on where you start:

- signing context
- base URL
- API format
- model IDs
- SDK client and package
- streaming format
- request headers
- region availability

Code on `bedrock-mantle` already sends Messages API bodies and streams with SSE, so it changes less. Code on `bedrock-runtime`, which uses InvokeModel or Converse, also needs new request and response shapes and moves off AWS EventStream. Either way, signing up provisions a new Anthropic organization.